Claude Platform's web fetch tool, which lets Claude retrieve content from specified webpages and PDF documents, is not HIPAA eligible. Its zero data retention (ZDR) status is different: the tool is ZDR eligible, with restrictions applying to Covered Models. The two statuses are listed separately for `/v1/messages` requests that use `web_fetch`, so the tool's ZDR eligibility does not make it HIPAA eligible.